A backend lead is asked how much server code a chat on Anthropic's hosted agents needs, and which library version to install before forking an example.

The road trip planner quickstart in anthropics/claude-quickstarts, a Next.js chat on a Claude Managed Agents session, requires `@anthropic-ai/sdk` 1.0.0 or later and has four API routes:

- `/api/session` creates or resumes the session behind the browser's cookie and returns the event log.
- `/api/stream` proxies the session's SSE (server-sent events) tail, keeping the API key server-side.
- `/api/chat` sends one `user.message`.
- `/api/interrupt` sends `user.interrupt` for the stop button.

The routes stay small because the session itself is the backend. The demo has no user accounts, so all four routes need real authentication in front of them before the app is exposed beyond one's own machine.